**What's the exact command for applying my Claude agent files from an unattended build runner?**

Use this from the project directory:

```bash
ant apply --yes .
```

Both arguments are doing work. The `ant` CLI's `ant apply` normally waits for you to approve its plan, and with no terminal attached it can't ask. It prints the plan and halts with `cannot ask for confirmation without a terminal; re-run with --yes to apply, or --dry-run to see the plan only`. Passing `--yes` supplies the approval.

The `.` names the directory to apply. Leave it off, and the command reconciles only the files that `claude-lock.json`, its lockfile, already tracks. A freshly added file, say a new memory store definition, would be skipped.